An email from Anthropic asks a warehouse-inventory assistant to end one client's no-retention arrangement, yet the dashboard for that client shows nothing wrong. The developer wonders whether to wait until the displayed state changes.

Waiting is the wrong choice. On Claude Platform, a zero data retention (ZDR) customer's status lives in `programs.efs.status`, the field shared with Enterprise Frontier Safeguards (EFS), and that status doesn't show every refusal. Whenever Anthropic tells a platform to stop ZDR for an end customer, the platform acts regardless of what the field says.

Stopping ZDR is a routing change: move the client's requests for models under the platform's ZDR terms to 30-day retention. The developer can give this action two triggers, the scheduled status check and a manual switch for instructions from Anthropic.